An estimator at a contract machining shop receives a request for a spacer the plant has made many times. He would like a price immediately and sees no reason to review the design again.

The quote-build skill in Claude for Manufacturing describes the approval gates of Chain 1, the plugin's gated sequence for getting to a quote. Gate 1 is the estimator sending the open questions, at step 4. Gate 2 is confirming the bid/no-bid decision, at step 5. Gate 3 is confirming the design, the tolerance reading and the operation list, at step 8.

In Chain 1, no line is priced without Gate 3 or a recorded override, and that includes a repeat part. The estimator either confirms the design, tolerance reading and operation list or has an override recorded. The fourth gate, releasing the quote, follows at step 11.